Nadia, a release manager, asks Claude Code to print a year of commit history. The command succeeds, yet Claude receives only a short snippet and a file path. She considers splitting the request into months by hand.

She doesn't need to. For a valid result, such as a command that exits 0, Claude Code's Bash tool gives Claude up to roughly 30,000 characters inline by default. Longer output is saved to a file in the session directory, and Claude gets that file's path plus a preview. In a local session the preview is up to 2,000 characters. The saved file is truncated past 64 MiB.

Claude can read or search that file for the rest, so Nadia can simply ask it to find the commits she cares about there.